A quality engineer reading through past vendor decisions wants to separate the ones that began with a defect blamed on a supplier from the ones that began with a customer quote.

The required `triggered_by` object gives him that split. It belongs to the selection record in Anthropic's claude-for-manufacturing plugin, which the `supplier-quote-request` skill writes when a buyer states which bid they chose. The object says what started the sourcing event and takes one of three forms: `{kind: quote, inquiry_ref, line_no, operation}`, `{kind: supplier_caused_flag, ncr_ref}` or `{kind: direct}`.

The engineer looks for `kind: supplier_caused_flag`, where `ncr_ref` points to the NCR behind the event; that flag is emitted by the `root-cause-capa` skill. A quote-triggered event names the inquiry, the line and the operation, as in the supplier-bid contract's sample data:

```yaml
triggered_by: { kind: quote, inquiry_ref: EH-RFQ-0912, line_no: 1, operation: "black oxide (OUTSIDE-FINISH)" }
```

The `direct` form carries no further fields.